The `/ramp` walkthrough in the legal-clinic plugin of Anthropic's anthropics/claude-for-legal repository onboards new law clinic students in about twenty minutes, and the student can pause it at any time. It follows a fixed order. Part 1 (5 minutes) gives the clinic context from the handbook, Part 2 (5 minutes) covers the commands, and Part 3 (8-10 minutes) runs practice exercises. Verification habits come after that.